**Q: I'm new to health apps and honestly a bit puzzled. How is chatting with an AI every day supposed to help anyone get diagnosed faster? What's Juno's idea here?**

Juno's aim is to give the doctor something short to read. The company wants to structure a patient's long medical history, lab results and daily conversation into something a doctor can read in a page, and so compress the path to diagnosis. The inputs come from what each user chooses to share: uploaded records, diagnoses and medications, data from connected devices and wearables where available, and voice or text check-ins with agents running on Claude. Claude Haiku reads each transcript and extracts symptoms and patterns. Anthropic's case study on Juno presents faster diagnosis as the company's goal, not as a measured result.